**How can I tell that Claude read my tool output as an injection attempt?**

*A teammate says our calendar agent is "tripping prompt injection defenses," but the requests succeed and I see no errors. What should I look for in the transcripts?*

Look at what Claude says and does after the tool returns. Two behaviors point to it: Claude refuses to act on the tool result, or Claude asks the user to confirm instructions that came from that result. If you find either, inspect the `tool_result` content your application sent to the Claude API. The likely cause is that your own directions, such as "now book the first free slot," are mixed in with the calendar data. Claude is trained to regard instructions in tool results as potentially untrusted third-party content. Strip the result down to data and deliver the directions outside it.